Is the Linux app built as a Zoom Video SDK custom session flow, or is it Meeting SDK? That question should be settled before any other preflight step. In a Video SDK flow, session events drive the UI and state, and meeting semantics should not. When a wrapper platform is involved, synchronization across the JS/native bridge needs checking too. These items make up step 1, "Confirm Integration Surface," of the Video SDK Linux preflight runbook in the partner-built Zoom plugin of Anthropic's knowledge-work-plugins repository.